**Mentioning a Claude Code session called "release notes"**

A session name like `api-worker` uses only letters and a hyphen, so `@api-worker` works as typed. A name such as release notes includes a space, and names with spaces or with anything outside letters, digits, hyphens and underscores must be wrapped in double quotes: `@"release notes"`. Picking the entry from the typeahead supplies those quotes automatically. This rule belongs to `@` session mentions, which name the recipient of a cross-session message in Claude Code v2.1.232 or later.